Pointing a region at a customer-owned bucket for Claude on Google Cloud's Agent Platform takes two pieces of information: the name the bucket has in Cloud Storage, and the decimal number of the Google Cloud project containing it. They are sent as `bucket_name` and `project_number`. Although the project value is a number, the field's type is string. Together the two fields form a `BetaGoogleManagedBucketReference`, used in the beta Update Google-Managed Data Controls request of the Claude API.